**Support thread: a PHP site after installing Anthropic PHP SDK v1**

**Developer:** Since we moved to v1 of the PHP SDK for Claude API version `2026-10-21`, our web server log gets this line on every page view: `Anthropic: ANTHROPIC_API_KEY and ANTHROPIC_AUTH_TOKEN are both set. Using ANTHROPIC_API_KEY.`

**Support:** That happens when `new Client()` gets no credential and both variables exist. The client sends the key and leaves its `authToken` property empty. The warning goes through `error_log()` once per process, and on a web server that works out to once per request. Unset whichever variable you don't use. The Ruby SDK release for the same API version prints the identical text once per process, on standard error via `Kernel#warn`.

**Developer:** We want the token. Can I keep the key in the environment?

**Support:** Yes, pass the token explicitly:

```php
$client = new Client(authToken: $token);
```

A credential you pass is used alone, so the environment's key is no longer sent alongside it. `Anthropic\Client` takes at most one of `apiKey`, `authToken`, and `credentials`, and throws `\InvalidArgumentException` for more. Only `null` means "not passed": `new Client(apiKey: '')` counts as passed and sends no credential.

**Developer:** On staging I unset both, and now `new Client()` throws `Anthropic\Core\Exceptions\AnthropicException`.

**Support:** Check `ANTHROPIC_PROFILE`. If it names a missing or invalid profile, v1 throws where earlier versions skipped it. The lookup order is `ANTHROPIC_API_KEY`, `ANTHROPIC_AUTH_TOKEN`, the profile named by `ANTHROPIC_PROFILE`, the workload identity federation variables, then the active profile on disk. The active profile is the one that the `active_config` file names, otherwise `default`. Earlier versions put the active profile ahead of the federation variables.